Gardeners send a plant-care app photos of sick leaves, and the app also keeps seed-supplier PDFs on hand. Its developer, about to try a different Claude model, worries that stored files will stop working after the switch. With the Files API, the rule depends on the file type: referencing a `file_id` (the ID returned when a file is uploaded) in a Messages request is supported on all models that support that type of file.

The leaf photos are the easy case, since images are supported on all current Claude models. The supplier PDFs need a check first, because model support for PDFs is documented separately with the PDF feature. The same goes for other file types, such as datasets used with the code execution tool, whose model support is documented with that tool.